**I switched a request from Claude Opus 4.6 to Claude Opus 4.5 and now get a 400. I left `inference_geo` in, figuring older models would just ignore it.**

They don't ignore it. Models earlier than Claude 4.6 don't support the `inference_geo` parameter, which selects where inference runs, and a request to one of them that includes it returns a 400 error. Claude Opus 4.5 is earlier than 4.6, so remove the parameter from those requests.

If one code path serves several models, add `inference_geo` only for Claude 4.6 and later. Pricing follows the same split: models before 4.6 always use standard pricing, while the 1.1x multiplier for `inference_geo: "us"` concerns only Claude 4.6 and later models.